**Q: I'm new to Semgrep. Does it learn from how my team handles alerts, and can it help with the actual fix?**

Anthropic's case study describes a Semgrep feature for each of those needs, both among the features powered by a variety of large language models including Claude. Memories learns and stores critical, security-relevant context about an environment as users triage findings and fix issues, and it uses that context to eliminate future false positives, the alerts that turn out not to be real problems. Autofix + Remediation guidance suggests one-click code fixes to remediate vulnerabilities. It also gives developers the context they need to understand the changes and feel confident merging them.